# How a Claude Code project is structured

Claude Code Projects, in public beta on Pro, Max, Ultra, Team, and Enterprise plans, divide a stream of work between one coordinator and many workers. A project is a single coordinating conversation with Claude together with the threads that conversation starts.

**The project conversation** is one long-running session in which Claude takes the role of Project coordinator. It reads what you send, decides which pieces become threads, and keeps track of every thread it started. Its view is limited: the coordinator sees what threads report back, not each step they take along the way.

**Threads** do the work. Every thread is a separate session with its own context window. It handles one piece of work and reports to the project conversation when it finishes. A thread that runs as a cloud session works on a branch of its own, and it opens a pull request when the task calls for one.

**The Overview pane** is where you follow all of this. It shows every thread at once and lists them by state, such as ready for review, waiting on you, and working, so you can tell which ones need your attention.

You create and use projects in three places: at claude.ai/code, in the Code tab of the desktop app, and in the Claude mobile app for iOS and Android. The browser and the desktop app offer two starting points. You can begin from scratch with the **New project** dialog when you already know the stream of work, or you can bring in the work of a cloud session that is already doing it.